**Threat model: secrets around a Claude Enterprise MCP tunnel on Docker Compose**

*Asset 1: the setup token.* With the **Setup token** option, the stack's setup component uses an Owner's setup token to add a certificate authority (CA) through the tunnel certificate API, which is in beta. Anyone holding the token can add a CA to the tunnel or revoke one until the token is revoked or expires. The control is early revocation: an Owner revokes it under **Setup tokens** on the tunnel's page right after setup passes. Nothing in the running install or its certificate renewals depends on it.

*Residual risk: CAs that outlive the token.* Revocation leaves every CA that the token added on the tunnel. Once per setup token, print the CA fingerprint of each install, counting stopped installs and those that share a cluster or host, and have the Owner compare them with **Certificates** on the tunnel's page. A tunnel that never had a setup token skips these steps.

*Escalation: a CA with no known origin.* Work with an Owner through the procedure for revoking an unused certificate. It begins by ruling out an old CA that some install still serves. If the CA is unexplained even then, also follow the response for a compromised MCP tunnel. The Owner having revoked the CA doesn't remove that step.

*Asset 2: the `data/` directory.* It contains the TLS key, the connect token and the CA key, the last of which is absent only when you use your own server certificate. The controls are:

- file permissions and encryption at rest
- treating access to Docker as root access
- an encrypted backup, renewed after each new CA or token